**`anthropic_skill` and versions published outside Terraform**

`anthropic_skill` treats the files you declare as what should be published. When a version of the skill appears from outside Terraform, the next plan from the Anthropic Terraform provider carries the warning "Skill changed outside Terraform". The plan has no way to show how the skill's files differ. It proposes publishing your declared files as a new version, and the next apply carries that out.